**Troubleshooting: a 400 after removing or changing the advisor tool**

*Symptom.* A Claude API conversation that used the advisor tool (beta, `advisor-tool-2026-03-01`), the server-side tool through which the request's model consults a second model, starts returning 400. The failure began when the application dropped the advisor from `tools` or edited its definition.

*Rule out the old result blocks.* Leftover `advisor_tool_result` blocks in `messages` are not an error in themselves. A later turn may omit the tool, and the model simply cannot consult the advisor on that turn. Confirm that the `advisor-tool-2026-03-01` beta header is still being sent, because it is what gets those blocks accepted.

*Cause 1: an advisor call is still pending.* Look at the previous response. After `pause_turn`, or with `tool_use` in the same turn, an advisor call may be unfinished, and a request that lacks the tool at that point is rejected with a 400. Put the advisor back in `tools` while the call is pending.

*Cause 2: the thinking history was invalidated.* Removing the advisor counts as an edit to `tools`, and so does changing its `model` or `caching`. Such an edit invalidates earlier thinking blocks. Where the history-editing check is enforced, which on Claude Opus 5.6, Claude Sonnet 5.6, Claude Fable 5.2 and Claude Mythos 5.2 means every account, the edited request fails with a 400.

*Fix for cause 2.* Add the beta `thinking-binding-controls-2026-08-01` and set `thinking.block_binding.prefix_mismatch_behavior` to `"drop_block"`. The setting is needed on the request that carries the edit and on each request after it, so sending it a single time is not enough.